During code review, Arjun notices that a colleague wrapped the lookup of a finished Claude agent session in a handler that swallows every error. It keeps the logs clean, but he suspects that some replies could vanish.

His suspicion is sound. The setup guide for the Linear × Claude Managed Agents quickstart says a webhook handler should catch 404 and 403 on `sessions.retrieve`, and only those. Those two are expected: an Anthropic workspace webhook fires for every session in the workspace, and sessions created under other API keys in that workspace aren't readable by yours. A 429 or a 5xx is different. The guide treats it as a real failure that should be retried, so it must not be discarded along with other people's sessions. Arjun asks for the catch to be narrowed to 404 and 403.